Plugins from anthropics/knowledge-work-plugins install differently in Anthropic's two supported products. In Claude Cowork, users install them from claude.com/plugins. In Claude Code, the repository has to be added as a marketplace first, and then a specific plugin is installed, here the sales plugin:

```bash
# Add the marketplace first
claude plugin marketplace add anthropics/knowledge-work-plugins

# Then install a specific plugin
claude plugin install sales@knowledge-work-plugins
```